Which requests for more spend get approved without a person looking is up to each Claude Enterprise organization. A job might approve anyone whose present cap is under a chosen threshold and hold members with bigger caps for an admin, reading the cap from `amount` in the request's `spend_summary`. That decision code runs after pending requests are listed and before they are resolved through the approve or deny endpoints of the Spend Limits API. It is the organization's approval policy.